**Giving Claude back a wait tool that was taken away**

To let a Messages API request pass again after a `tool_removal` block withdrew the async wait tool, two pieces are needed. First, `tools` keeps its wait tool entry, which is the only definition available, because a mid-conversation addition can name the wait tool but can't define it. Second, `messages` end with the `system` message below, positioned after the final `user` message. Its content is a `tool_addition` block.

```json
{"role": "system", "content": [{"type": "tool_addition", "tool": {"type": "tool_reference", "name": "wait"}}]}
```